**We put the tunnel hostname in every field of the Tunnel OAuth configuration for consistency. Now sign-in sends people to a page that never loads. Wasn't that the right approach? (MCP tunnel, Claude Enterprise)**

Not for **Authorization endpoint**. That field has to hold a sign-in URL that your members' browsers can reach. When sign-in redirects to a tunnel address that doesn't load, change **Authorization endpoint** in the Tunnel OAuth configuration to the reachable sign-in URL.

Tunnel hostnames have a place in other fields: **Token endpoint** and any **Registration endpoint** take one when you route the token exchange through the tunnel.

An install that doesn't use a Tunnel OAuth configuration has the same goal. Choose how Claude finds the endpoints, and apply that method so browsers get a URL that loads.